**Asking Claude for supporting sources**

Asking for sources is a tactic that Anthropic recommends for reducing hallucinations, the errors in which an AI makes something up. The user asks Claude, or another AI, to find sources that back up its claims. If the AI has already given sources, the user asks it to check that those sources actually support what it is saying. The tactic therefore applies both to an answer with no citations and to one that already has them.